**Q: No Claude icon in my VS Code window. Isn't clicking that icon the only way to start chatting with Claude Code?**

No. The chat panel of the Claude Code VS Code extension can also be opened from the Status Bar or from the Command Palette. The Command Palette is VS Code's searchable command list, and you bring it up with `Cmd+Shift+P` on Mac or `Ctrl+Shift+P` on Windows and Linux.

To get the icon itself back, open a file, confirm VS Code is 1.94.0 or later, and temporarily turn off other AI extensions. Check workspace trust as well, because the extension doesn't work in Restricted Mode.